Claude Tag received two configuration changes in the Claude Code 2.1.290 changelog. The limit on channel instructions became 8,192 characters instead of bytes, so that non-English text gets the same room, and the Configure page gained a character count beside Save. An optional Path prefixes field was also added for creating a custom connection in an access bundle. With it, the connection's allow rule can cover only those paths instead of the whole host.